Anthropic Sandbox Runtime (srt) should be installed outside every allowed write path. Two placements meet that rule: a global prefix that lies outside those paths, or `npx` run from outside the project. A copy in `<project>/node_modules/` with the project writable can be rewritten by a sandboxed command, and the next `srt` there runs the result unsandboxed. A copy compiled into an application is unaffected. The global install command is:

```bash
npm install -g @anthropic-ai/sandbox-runtime
```